Some MCP servers, Slack among them, do not support Dynamic Client Registration. For those servers, Anthropic added pre-configured OAuth client credentials to Claude Code, its agentic coding tool, in release 2.1.30. A user provides the credentials when running `claude mcp add`, by passing the `--client-id` flag and the `--client-secret` flag.